A car-rental firm's co-founder signed up for Claude Platform on AWS through AWS Marketplace with her own address, then handed operations to a platform team. The team wants to know who will be emailed when spending halts requests.

It depends on which ceiling was reached:

- **The usage tier's monthly spend cap:** the organization's **Email recipients** and the AWS Marketplace sign-up address.
- **An organization spend limit set by an Admin:** only the organization's **Email recipients**. The co-founder hears nothing unless her address is listed there.
- **A workspace spend limit:** that workspace's **Email recipients**, set under **Workspace limits**, falling back to the organization's when the workspace has none. The sign-up address receives this notice too.

Role-based recipients such as all admins aren't available on Claude Platform on AWS, so the team enters addresses on the Claude Console's **Spend limits** page.